**Which features fail tells you where to look**

To diagnose missing features in the Claude for Outlook add-in, test the email you have open. If attachments and open drafts work but triage, search, and free/busy lookups do not, mailbox access may still be awaiting approval. If reading attachments or changing an open draft fails too, check for an older Chrome or Microsoft Edge (Outlook on the web), an older WebView2 Runtime, which shows add-ins in Outlook on Windows, and content blockers such as ad blockers. "Older" means version 137 or earlier.